An application that creates Claude Managed Agents sessions may want a record of each session's workspace. That information arrives in the headers of the session creation response, so it can be saved as soon as the session exists. No special technique is involved, because the header accessors used on Messages API responses work for other Claude API endpoints too, Managed Agents included. The header to read and store is `anthropic-workspace-id`.